**Q: Our client gets `media_download_failed` from the Claude API. It sounds like a network blip, so I added retries with backoff. Good enough?**

No, plain retries are the wrong remedy here. The Messages API (`POST /v1/messages`) sends `media_download_failed` with HTTP status 400 when one or more images or documents could not be downloaded from their URLs and trying again is not expected to help.

Change the request first. The affected blocks are listed in `paths`, and for each of them you have three options: fix its URL, send its content another way, or remove the block. Once every listed block has been dealt with, retry the call.